**A review labeler that needs parseable JSON and three allowed labels**

A service labels product reviews as positive, negative or mixed and parses Claude's reply as JSON. Starting the reply through a closing `assistant` message, a prefill, returns a 400 error in the Messages API on any model other than Claude 4.5 and earlier ones. A schema handles the job: the response conforms to it, and listing the three labels in an `enum` restricts the value to them, apart from capitalization on Claude 5.5 and earlier models. The feature is structured outputs.